A support engineer at a software agency receives a one-line ticket from a client: the meeting page won't show everyone in a grid. He needs to know what to ask before anyone touches code.

Zoom's partner-built plugin for Claude, in the anthropics/knowledge-work-plugins repository, has a reference called "Web: SharedArrayBuffer and Gallery View". For a gallery view or performance issue in the Zoom Meeting SDK for Web, it lists three questions:

1. Is the app using Client View (CDN) or Component View (npm)?
2. Is the app served over HTTPS?
3. Does the browser report `crossOriginIsolated === true`?

The third question bears directly on the likely cause, because the same reference attributes many gallery view and performance issues to missing cross-origin isolation. The engineer can send all three questions in his first reply and ask the client to read `window.crossOriginIsolated` from the DevTools console.